The MCP Infrastructure Working Group's charter sets out how the group should build for the Model Context Protocol project. It should build on existing repositories and tools. Its shared workflows should make resources easy to create, manage and remove. Configuration and changes should be recorded, so that they can be reviewed and reproduced.